Lena built a Python travel assistant in which Claude calls her fare-lookup and weather tools in a loop. When a conversation drags, she cannot tell whether the requests to Claude or her own tools are slow.

The OpenTelemetry spans from the Claude SDK separate the two. A span is one timed step, and the `anthropic` package emits these inside Lena's process. Each request that the SDK sends produces a span of kind CLIENT. Each tool that the SDK's tool-runner helper executes produces a span of kind INTERNAL. Comparing the two kinds shows which side used the time.

To receive them, she installs `opentelemetry-sdk` and an exporter and registers a global tracer provider before the first call she wants traced. Work inside Anthropic's servers is covered by the API's separate spans. SDK tracing was in beta as of October 13, 2026, so span names and attributes can change.